**Q: We haven't hooked up Westlaw yet. Will `/employment-legal:worker-classification` put a big warning banner at the top of the analysis?**

No standalone banner goes above the output. Before emitting its analysis, the skill in Anthropic's claude-for-legal repository runs a research-connector pre-flight: Claude checks whether a legal research connector is reachable for the session, meaning Westlaw, CourtListener or any firm-configured research MCP. If no connector returned results when the tests were researched, or none is configured at run time, that gets recorded in the **Sources:** line of the reviewer note. The per-citation `[model knowledge — verify]` tags, which mark citations recalled from training data, remain inline.